Data kept in a CSV file, a SQLite file, Snowflake or Databricks can all be questioned through one plugin in the Claude marketplace. Support extends to further warehouses and databases as well, and the condition is that the AI tool in use is able to query them. This range of data sources belongs to Analytics Agent, which returns a number and shows how it is calculated.